**Command Channel example page (Zoom plugin, Video SDK for Windows)**

"Command Channel" is an example page in the Zoom plugin, which lives under `partner-built/zoom-plugin` in Anthropic's knowledge-work-plugins GitHub repository. The page covers the Zoom Video SDK for Windows and supplies complete working C++ code for custom command messaging between participants. As the official sample for this feature, it points to `VSDK_CommandChannel`, found in the zoom/videosdk-windows-rawdata-sample repository on GitHub.